Some mornings a greenhouse's watering advisor fails to post its daily note, and the grower's nephew, who wrote it in Python, has nothing to look at. He wants two lines per Claude call: where the request went, and which HTTP status came back.

Middleware in the Anthropic Python SDK, a function that runs around each request, can read both. Before forwarding, `request.method` and `request.url` describe the outgoing request. `call_next(request)` passes it to the next handler and returns the response, which has `status_code`.

```python
from typing import Any

from anthropic import Anthropic, APIRequest, APIResponse, CallNext


def trace(request: APIRequest, call_next: CallNext) -> APIResponse[Any]:
    print(f"sending {request.method} {request.url}")
    response = call_next(request)
    print(f"got {response.status_code}")
    return response


client = Anthropic(middleware=[trace])
```

The last line of the function matters: middleware returns the response it received or a replacement for it. Automatic retries pass through `trace` too, so each attempt prints its own pair of lines.